**I need the actual slide deck someone uploaded to a claude.ai chat, layout and all. Possible with the Compliance API?**

That depends on how claude.ai stored the attachment. Some uploads, including some PowerPoint, Word, and PDF files, are stored as extracted text. For those attachments the Compliance API doesn't include the original file, and the file content endpoint returns the extracted text instead. If your deck was handled that way, you'll get its text and not the presentation file. This affects some uploads of those types, not every one, so code that downloads attachments should be ready to receive extracted text where it might have expected the original document.